Phoning an existing `Customer` or `Evangelist` as though they were a prospect is embarrassing, and it happens when no lifecycle filter is applied. The fix is to admit only contacts whose `lifecyclestage` is Lead or MQL. One exception applies: a contact with a blank stage is included, flagged with "⚠ Lifecycle stage not set — confirm this is a lead before calling." Claude is given this rule by the lead-triage skill, part of Anthropic's Small Business plugin.